**Live account trends versus cached creative data in the QuickDesign CLI**

Two views of a user's Meta ad performance differ in freshness in the QuickDesign CLI. A breakdown by individual creative comes from cache, so its numbers may trail what is happening on Meta; that view is `quickdesign meta report`. Trends for the whole ad account over time, set beside the previous period, are pulled from the live Meta API in 10–30 seconds, with either `--preset` or `--since` and `--until` choosing the window. That view is `quickdesign meta insights`.

```bash
quickdesign meta report --account act_X --preset last_30d
quickdesign meta insights --account act_X --since 2026-05-01 --until 2026-05-31
```